**What did Rakuten say was its biggest takeaway from rolling out AI agents?**

Anthropic put this question to Yusuke Kaji, General Manager of AI for Business at Rakuten, in a Q&A about the company's adoption of Claude Managed Agents, a suite of composable APIs for building and deploying cloud-hosted agents at scale. Kaji said the biggest learning was a hypothesis that Rakuten validated through its journey: "you need to completely transform the way you work to maximize the 'marginal returns to intelligence.'" In his telling, the lesson concerns working practices, and he calls for a complete transformation of them. He presented the point as something Rakuten had tested and confirmed through its own experience with agents.